**I'd like a ten-minute drain window when we stop a self-hosted Claude Managed Agents server. Possible?**

A drain window is possible, but ten minutes is over the cap. The setting is `server.shutdown_delay` (environment variable `CMA_SERVER__SHUTDOWN_DELAY`), and the largest value it allows is `5m`.

It controls how long the server carries on serving once it has received a stop signal. Throughout that period, the readiness probe answers `not_ready`. The default is `0s`, so there is no such period unless you configure one. Write the value as a duration, meaning a number followed by a unit, like `30s` or `5m`:

```yaml
server:
  shutdown_delay: 5m
```